**Several file frames per file (Inference hooks)**

File frames don't map one to one onto files. Each is a request that Inference hooks (Claude Enterprise; file checks in beta) sends to an AI security server, with its own `request_id` and its own verdict. A document that a member attaches in a chat or a project can generate two of them, with nothing linking the pair, and uploading the same file again generates another. The server shouldn't count frames as files. It should base every verdict only on what that frame holds, so that the same file gets the same answer.